Reading older remote sessions from the Claude Compliance API calls for the default sort order. When `GET /v1/compliance/apps/sessions/remote`, the list of cloud-run sessions, is sorted with `order_by=updated_at`, a first-page `updated_at.gte` or `updated_at.gt` value more than 30 days in the past is rejected with a 400. A client that needs sessions from before that window should list them with `order_by=created_at`.